**Where to turn when building a Claude skill: a decision guide**

A Claude skill is a folder with a `SKILL.md` file of instructions. Anthropic's Complete Guide to Building Skills for Claude closes with a list of resources, and the right one depends on the situation.

**If this is your first skill,** begin with the Best Practices Guide. The API docs come second, as a reference to consult when needed.

**If you can describe the skill but have not written it,** use skill-creator. This skill is built into Claude.ai and available for Claude Code, and it can generate skills from descriptions. The suggested request is "Help me build a skill using skill-creator".

**If you have a draft and want it assessed,** skill-creator also reviews skills and provides recommendations. Ask "Review this skill and suggest improvements".

**If you want something to adapt,** the public GitHub repository anthropics/skills holds Anthropic-created skills that you can customize. The guide also names three collections of production-ready skills to clone, modify and use as templates:

- Document Skills cover PDF, DOCX, PPTX and XLSX creation.
- Example Skills show various workflow patterns.
- The Partner Skills Directory has skills from partners such as Asana, Atlassian, Canva, Figma, Sentry and Zapier.

**If you have a general technical question,** take it to the community forums at the Claude Developers Discord.

**If you have found a bug,** file it in GitHub Issues at anthropics/skills/issues. The report should give three things: the skill name, the error message and the steps to reproduce the problem.